**Lower cost for tokens a session has already seen**

A stateful Claude Managed Agents session moves between `running` and `idle` as new messages arrive, and its earlier conversation repeats along the way. Those repeated historical tokens are cached, so they take less processing time and cost less. How much a cache read costs depends on the model in use, and one number should not be assumed for all models. The mechanism responsible is prompt caching, which Managed Agents provides as a built-in session feature.